**Variation as the enemy: the quality tradition behind TAMKO's use of AI**

TAMKO Building Products has manufactured asphalt roofing shingles for 82 years, chiefly for homes. Its headquarters is in Galena, Kansas, and it operates plants across the country. In Anthropic's "Voice of the CEO" customer story, Chairman and CEO David Humphreys traced the company's interest in AI to ideas much older than language models.

For decades, Humphreys said, TAMKO's culture has rested on the quality teachings of W. Edwards Deming and on Six Sigma. He summarized what the two have in common: "in manufacturing, variation is the enemy, and data is how you fight it." A line that runs the same way each day yields a good product at a good cost, and a line that drifts does not.

TAMKO's plant in Columbus, Kansas, illustrates the problem. It produces the polyester mat that reinforces TAMKO's high-end shingles. Polyester pellets are melted, pushed out as thousands of fine filaments and laid into a sheet, and a broken filament forces the line to stop and restart. Humphreys said that in the winter of 2023 to 2024 the line went through as many as 130 restarts a day, the most persistent problem the plant had ever had.

In 2022 TAMKO had set itself the goal of plant processes that largely run themselves: once started, a process adjusts and corrects itself toward its target. By Humphreys's account, the company had years of data and the discipline to use it, but no engine able to make sense of data that complex. In early 2024 he saw what large language models could do and concluded they were the missing piece. He called generative AI "the most powerful tool for fighting variation we've ever had."